**"I fixed the bug" is a claim, not a result**

Handing a coding transcript to an LLM judge yields a grade for how the agent described its work. For an agent built on Claude Platform that changes files or data, the eval needs to know what actually changed. The reliable method has two steps: let the agent perform the task in a workspace that can be discarded afterwards, then score the leftovers programmatically. This practice is called grading the end state, and it applies to any agent that acts on an environment.